**Picking topics for a tool-use eval. My Claude agent has a lookup tool and I want to see whether it can really use it. Any rule for choosing subjects?**

Choose subjects that are obscure or synthetic (invented for the test), enough so that recall alone can't produce the answer. With real, named entities, a model may answer from parametric memory, the knowledge it already carries from training, and pass a case although the point was to test retrieval or tool use.

For example, a question about a world-famous landmark may be answerable without a lookup, while a question about a fictional warehouse that exists only behind your tool is not. The rule applies when your goal is to learn whether the model can do the work. For each case, ask whether a well-read model could answer it with no tool at all.